**Q: We're on Slack Enterprise Grid and Claude stopped answering in every one of our workspaces at the same moment, DMs included. I've been combing through Claude's admin settings for what changed and can't find a thing. Where should I look?**

Look at Slack's side. On Enterprise Grid, the Claude app has an organization-level authorization, and it can be revoked in Slack without anything changing in Claude. Once that happens, the mentions never reach Claude at all, so Claude Tag gives no reaction and no reply in any channel or DM, in any workspace of the Grid. A Slack org owner or org admin fixes it by reinstalling the app over the existing one, without uninstalling first.